**Q: Does the CodeRabbit plugin for Claude Code just read code as flat text, without any sense of its structure?**

No. The CodeRabbit plugin for Claude Code performs context-aware analysis, and its Claude marketplace listing names two means of doing so. One is AST parsing, where AST stands for abstract syntax tree, a representation of a program's syntactic structure. The other is codegraph relationships, meaning the connections between parts of the code. Both are ways of taking structure and context into account during a review, so the plugin's analysis is not described as a plain reading of text.